For an internal admin panel at a crowdfunding site, a developer wants a view that shows only the recurring agents that one chosen person set up. His first version downloads the whole list and filters it in the browser.

A self-hosted Claude Managed Agents server can do the filtering. Recurring agents there are scheduled deployments, and the list request takes the creator's subject (their `sub` claim in the identity provider, unless `subject_claim` names another claim) in the `created_by_ids[]` query parameter. The subject must be percent-encoded, so `staff|4821` becomes:

```
created_by_ids[]=staff%7C4821
```

Two betas have to accompany the request: `managed-agents-2026-04-01` and `self-hosted-2026-12-01`. Send only one, or neither, and the server lists every person's deployments. Before archiving anything from the filtered view, an administrator should check that each result names the chosen person as creator.